An animal shelter's newsletter tool has Claude update a Word file each month by altering its underlying XML. Twice now the finished file refused to open, and nobody could tell which change broke it.

The fix is a script-driven validation loop in an Agent Skill, the Claude Platform package of instructions and files that Claude uses when a task calls for it. For a Skill with code that includes these validation and packing scripts, the process reads:

```markdown
1. Make your edits to `word/document.xml`
2. **Validate immediately**: `python ooxml/scripts/validate.py unpacked_dir/`
3. If validation fails:
   - Review the error message carefully
   - Fix the issues in the XML
   - Run validation again
4. **Only proceed when validation passes**
5. Rebuild: `python ooxml/scripts/pack.py unpacked_dir/ output.docx`
6. Test the output document
```

Validation comes straight after the edit, so errors surface early. Packing waits for a passing result, and the rebuilt DOCX file still gets tested at the end.